`/new-sdk-app` is the command in the Agent SDK Dev plugin, available on the Claude plugin marketplace, that creates a new Claude Agent SDK project. It is run like this:

```
/new-sdk-app
```

The command is interactive and collects four choices through prompts. It asks which language the project will use, TypeScript or Python, and it asks for a project name, an agent type and a starting point.